**Q: Need one specific version of a Code Artifact from Anthropic's Compliance API. Which endpoint, and how does the body arrive?**

Use Download Code Artifact Version Content, which takes both the Artifact's ID and the version's ID in the path:

```
GET /v1/compliance/apps/code/artifacts/{artifact_id}/versions/{version_id}
```

It streams the content of that one version as the response body. The body comes in chunks with no `Content-Length`, so your client can't read the total size from that header and should consume the stream until it ends. For an Artifact's current content, the Compliance API has a separate endpoint, Download Code Artifact Content, whose path ends in `/content`.